Kenji is used to Claude Code pausing at his claude.ai usage limit and resuming by itself. This time he hit a weekly limit that resets in three days, and no countdown began.

Automatic continue (Claude Code v2.1.234 or later) is on by default in interactive sessions with a claude.ai subscription, but Claude Code doesn't start the wait on its own in three cases:

- The reset is more than 24 hours away, as a weekly limit can be.
- The session is a Remote Control or agent team teammate session. A person at that terminal can still start a wait.
- The limit is an Opus or Sonnet limit and you run a model outside that family, so your next turn may not hit it.

The last exception doesn't cover `opusplan` or other model settings that run plan mode on the limited family. Kenji can still start a wait himself from `/rate-limit-options`.